Priya, a platform engineer at a logistics company, runs several MCP (Model Context Protocol) servers. She wants traffic to those servers routed through a hostname that Anthropic assigns, and she wants to set this up from a script.

The Claude API's Create Tunnel endpoint fits this job. A request to `POST /v1/tunnels`, at the full URL `https://api.anthropic.com/v1/tunnels`, creates an MCP tunnel and returns it with its hostname in the `domain` field. The endpoint belongs to the Tunnels API, which is in research preview and may change without a deprecation period. Her request must carry the header `anthropic-beta: mcp-tunnels-2026-06-22`.

```bash
curl https://api.anthropic.com/v1/tunnels \
    -H 'Content-Type: application/json' \
    -H 'anthropic-version: 2026-10-21' \
    -H 'anthropic-beta: mcp-tunnels-2026-06-22' \
    -H "Authorization: Bearer $ANTHROPIC_API_KEY" \
    -d '{"display_name": "Warehouse tools"}'
```

The new tunnel rejects MCP traffic until Priya adds at least one CA (certificate authority) certificate.